**Q: I inherited a working commerce agent from a teammate. Which Claude for commerce plugin commands are useful now that the thing already exists?**

Two of the Claude Code plugin's commands take an existing agent as their starting point, and they serve different goals. If the agent needs to do more, `/add-commerce-flow` extends it by one flow: it copies the flow's skill, wires the tools involved, and writes the first eval cases. If you want to see how the agent measures up, `/review-commerce-agent` maps it and compares it with the Claude for commerce reference implementation. You then pick the parts to convert, and the command converts those. For inherited code, the mapping step is a reasonable place to begin.